An IT administrator is asked to prepare a team of analysts to reach the company's Atlan catalog from Claude Code. His first question is how many secret keys he will have to issue and hand out.

For the Atlan plugin for Claude Code the answer is none, because it requires no API keys. The plugin is powered by the Atlan MCP server, which supplies the tools that Claude Code calls to work with the catalog, and it authenticates with OAuth 2.1. Under that arrangement a person signs in through a login page instead of pasting a key into a configuration. Each analyst installs the plugin and runs `/mcp` in Claude Code, which opens a browser-based login flow.